# How to run a Claude Code hook in PowerShell on Windows

Command hooks are shell commands that Claude Code runs at lifecycle events. On Windows you can choose PowerShell for any individual one.

**1. Set the shell on the hook.** Add `"shell": "powershell"` to the command hook:

```json
{
  "hooks": {
    "PostToolUse": [
      {
        "matcher": "Write",
        "hooks": [
          {
            "type": "command",
            "shell": "powershell",
            "command": "Write-Host 'File written'"
          }
        ]
      }
    ]
  }
}
```

Claude Code finds the executable for you. It auto-detects `pwsh.exe`, which is PowerShell 7 and later, and falls back to `powershell.exe` for Windows PowerShell 5.1.

**2. Point to scripts with an absolute path.** The general rule for hook scripts is to build the path from `${CLAUDE_PROJECT_DIR}`, the project root. An exec-form hook needs no quotes around it, and a shell-form hook needs double quotes. A PowerShell shell-form command accepts two spellings, `${CLAUDE_PROJECT_DIR}` and `$env:CLAUDE_PROJECT_DIR`:

```json
{
  "type": "command",
  "shell": "powershell",
  "command": "& \"$env:CLAUDE_PROJECT_DIR\\.claude\\hooks\\check.ps1\""
}
```

**3. Use double quotes around paths.** Path placeholders such as `${CLAUDE_PROJECT_DIR}` work inside double-quoted strings. They fail inside single-quoted strings, because PowerShell doesn't expand variables there.

**4. Avoid the bare spelling.** Writing `$CLAUDE_PROJECT_DIR` with neither braces nor the `env:` prefix makes PowerShell resolve it to `$null`. The script path is then left without its project-root prefix.